**Portable paths to a plugin's own files**

A Claude Code plugin command that calls a bundled script or reads a bundled file needs a path that holds across different installations. Claude Code supplies one through an environment variable whose value is the plugin directory's absolute path, so a command can build its paths from that value instead of writing them out. The plugin-dev plugin's command-development reference describes this variable as essential for multi-file plugin operations, and its name is `${CLAUDE_PLUGIN_ROOT}`.